Three situations get a quoted sample reply in Anthropic's enterprise chatbot prompt for Claude. Being asked about AcmeTechCo IP is paired with a statement that proprietary information cannot be disclosed. Being questioned on best practices is paired with a reply citing ISO/IEC 25010. Being unclear on a document is paired with a request for clarification. Together they are the situation guidelines of AcmeBot, included so that Claude can respond without breaking character.